**Queue worker in Go: each job row holds a serialized Claude request. I need to log the model name, then send the request exactly as stored. How?**

Make two calls with the Anthropic Go SDK, v1.20.0 or later. `UnmarshalJSON` fills the struct so that your code can read its fields, and `param.SetJSON` attaches the raw bytes so that nothing is lost on the way out:

```go
var params anthropic.MessageNewParams
if err := params.UnmarshalJSON(b); err != nil { // b: stored JSON
	panic(err)
}
param.SetJSON(b, &params)

fmt.Println(params.Model)
message, err := client.Messages.New(context.TODO(), params)
```

For `MessageNewParams`, the SDK now sends the stored JSON in place of the struct's body fields. Changing one of those fields afterward doesn't alter what is sent.